A logistics company is adding a chat assistant for its dispatchers. One team calls the Claude API directly, and another works through Google Cloud. Both want a declined request to be tried on another model automatically, and the lead engineer needs to know whether one approach covers both teams.

The feature is server-side fallback, which retries a refused request on another model within the same API call. It is in beta on two platforms: the Claude API, and Claude Models on Google Cloud (Anthropic managed). If the Google Cloud team uses that Anthropic-managed offering, both teams are covered.

Because it is a beta, it is enabled with the beta header `server-side-fallback-2026-07-01`. The Python SDK takes that value in the `betas` list of `client.beta.messages.create`, next to the `fallbacks` field:

```python
fallbacks="default",
betas=["server-side-fallback-2026-07-01"],
```